**How can I confirm that a credential is really gone from a Claude Tag Bundle? Fetching by ID says 404, which seems conclusive.**

It isn't conclusive for credentials. When a person replaces a credential's secret in claude.ai, the credential gets a new ID, and the old ID returns `404` from the Claude Tag API (beta) even though the credential still exists. The same trap applies to a `DELETE` that you resend after a `503`: its `404` might reflect a changed ID and not a completed deletion.

Verify by listing the Bundle's credentials and searching for an entry with the same name and hosts. A match is your credential under its current ID, which you should use from then on.